Every step in Anthropic's clinical-trial-protocol-skill (anthropics/healthcare on GitHub) is defined as an independent skill in its own file. Collecting device or drug information is `00-initialize-intervention.md`, and clinical trials research with FDA guidance is `01-research-protocols.md`. Protocol sections 1-6, 7-8 and 9-12 belong to `02-protocol-foundation.md`, `03-protocol-intervention.md` and `04-protocol-operations.md` respectively. NIH protocol generation is `05-generate-document.md`. These six subskills live in the `references/` directory.